**Q: I'm porting a Claude API integration from one SDK language to another and can't find the "think harder" knob. What's it called in each?**

The setting is effort, the main control for how much Claude Opus 5.6 thinks. Its spelling depends on the language:

| Where | Name |
| --- | --- |
| Claude API parameter | `output_config.effort` |
| Java and PHP SDKs | `outputConfig.effort` |
| C# and Go SDKs | `OutputConfig.Effort` |

The default on Claude Opus 5.6 is `medium`, which is also the recommended place to begin. If your port includes a move from Claude Opus 5.5, don't count on the old value behaving the same way. A given level produces a different amount of thinking on Claude Opus 5.6, so test several levels on your own tasks.